**Q: I run two Claude Code sessions side by side, and one of them just printed "Cross-session message was dropped at the recipient session's inbox". Did my message arrive or not?**

It did not reach Claude on the other side. A cross-session message is one Claude sends from one of your sessions to another on the same machine. This line means the receiving session's inbox discarded it before Claude there read it. The line identifies the recipient, and if the recipient supplied a reason, it follows a dash:

```text
Cross-session message was dropped at the recipient session's inbox (recipient: uds:/tmp/cc-socks/13605.sock) and not delivered — its queue of undelivered peer messages was full. Claude was told not to resend right away.
```

Several drops can share one line, which then opens in the plural, such as `Cross-session messages (12) were dropped`.